**I assumed a Claude Managed Agents session means exactly one agent, so I'd have to build fan-out myself. True?**

That assumption is wrong. Multiagent orchestration in Claude Managed Agents lets the agent of a session hand work to other agents, either as subagents or in workflows. It also lets that agent consult an advisor model.

For large fan-out, look at dynamic workflows. A dynamic workflow is a program that the agent itself writes in order to run many agents in the background and combine their results. An agent asked to review dozens of modules, for example, could write a workflow that runs many agents across those modules and merges their findings.